Superdesign is a plugin listed in the Claude marketplace on claude.com. Its listing describes it as a way to design or redesign three kinds of work: frontend UI, presentations and marketing graphics. All of that work takes place on the Superdesign infinite canvas. The wording covers both new designs and reworking existing ones, since the description opens with "Design or redesign".